**When to use MCP resources**

Resources, the app-controlled primitive of a Model Context Protocol (MCP) server, are what you use when you need to get data into your app, including its user interface (UI). Your application code chooses when to fetch the data and what to do with it. Tools are instead meant for extending Claude's capabilities, and prompts are meant for offering users predefined workflows.